# Capacity and errors when a refused request falls back

In server-side fallback, the API retries a refused request on another model and returns one response. The feature is in beta under the header `server-side-fallback-2026-07-01`, on the Claude API and on Claude Models on Google Cloud (Anthropic managed). Each run of a model within such a request is an *attempt*, and the state of the fallback model decides what the caller sees.

**The fallback model has no capacity.** Suppose that `claude-fable-5` declines and the next model, `claude-opus-4-8`, is rate limited or overloaded. The caller doesn't receive that model's 429 or 529 error. The response is the refusal from `claude-fable-5`, and no later entry in `fallbacks` is tried. The field `stop_details.recommended_model` holds the ID of the model that was unavailable, here `claude-opus-4-8`. A handler that watches only for 429 and 529 errors therefore never notices this condition.

**The fallback attempt starts and then fails.** A server error that occurs once the attempt is under way does reach the caller, exactly as it would on a direct request.

**How limits are charged.** Rate limits are counted per model:

| Situation | What is counted |
| --- | --- |
| An attempt runs and answers | Its own model's limits |
| An attempt runs and declines | Its own model's limits, despite the refusal |
| A rate limit blocks an attempt | One request and no tokens |
| Sticky routing serves the turn | The fallback model's limits only |

Sticky routing is the best-effort behavior that sends later requests of a conversation directly to the fallback model that answered earlier. A turn in which `claude-fable-5` declines and `claude-opus-4-8` answers draws on both models' limits, while a sticky turn draws on those of `claude-opus-4-8` alone.